**`cost.total_cost_usd` in the Claude Desktop on 3P status line input**

`cost.total_cost_usd` is a field in the one line of JSON that Claude Desktop on third-party (3P) sends to a status line program, the program an organization installs to show its own text above the message box. It holds the session's estimated cost so far, as a number in US dollars with up to six decimal places and no exponent. The app includes it only while `inferenceModelPricingEnabled` is on and the session has an estimate. Treat the value as display-only, because it can differ from your provider's bill.

```json
{"session_id":"test","cost":{"total_cost_usd":1.24}}
```